Labels such as "On track", "Review" and "Overdue" on pages from Anthropic's Small Business plugin are colored by meaning alone. The classes `.status--good`, `.status--warn` and `.status--critical` each set a semantic color as text over the matching `-soft` background. Visually the tag resembles a stamp: a rectangle with `border-radius: 3px`, uppercase letters, `letter-spacing: 0.04em`, and the body font at weight 600 in size `--text-xs`. Despite avoiding a rounded badge shape, the plugin's style guide calls it the status pill.

```html
<span class="status status--good">On track</span>
<span class="status status--warn">Review</span>
<span class="status status--critical">Overdue</span>
```